Lucía maintains an open source library, and Claude Code keeps declining a risky git operation while it works unattended. She wants the exact wording of the built-in rule, and she has been writing `jq` filters to dig it out of a long JSON dump.

The filter isn't needed. `claude auto-mode defaults` prints the built-in rules of the classifier that reviews tool calls in auto mode, and its `--label` option takes the start of a rule's label:

```bash
claude auto-mode defaults --label 'Git Destructive'
```

Matching is a case-insensitive prefix on each rule's label, so `'git destructive'` works equally well, provided she supplies the beginning of the label. Sections with no match print as empty lists, which is normal.

If `/status` in auto mode shows `Auto mode server` as `Enabled`, the server's built-in rules can differ from what this command prints.